A consultant who switches between several clients' cloud setups runs a deployment and is told that the network he specified cannot be found, though he can see it in the console. A leftover shell setting may be the cause. While the Long-Horizon Coding Agent demo (the archived repository anthropics/riv2025-long-horizon-coding-agent-demo) was being deployed, a shell session had `AWS_REGION` exported to a region other than the target. CDK, the tool that deploys the demo's infrastructure stack, picked up that value, tried to deploy there, and failed with VPC-not-found errors. The demo's LEARNINGS.md says to override the region explicitly whenever CDK commands are run, with `<REGION>` standing for the target region such as `us-east-1`:

```bash
make deploy-infra AWS_REGION=<REGION>
```

The alternative is to clear the variable first with `unset AWS_REGION`.